**Did Claude Code 2.1.310 change anything about auto mode prompts or about memory in headless runs?**

It improved both. In auto mode, Claude Code shows a prompt before the first read outside the working directories. As of 2.1.310, that prompt says when blocking those reads will make shell commands ask for permission, so you can see that consequence while deciding.

The memory improvement concerns non-interactive sessions, meaning those started with `-p` or through the Agent SDK. Version 2.1.310 improved their memory use during compaction when the transcript file is very large.